The release status of Enterprise Data Controls on Claude Platform is beta. The feature lets an organization turn off Anthropic Human Review, in which a small team at Anthropic can review what automated safety monitoring finds, for workspaces on Anthropic-managed storage. It is available under the organization's agreement with Anthropic, such as the Internal use only terms, the Commercial Terms of Service and the Service Specific Terms.